**`limit` and `page` on Get Chat Project Usage**

`limit` and `page` control pagination on the Claude API's beta Get Chat Project Usage endpoint (Claude Enterprise plan, `read:analytics` scope). `limit` sets the number of results per page, from 1 to 1000, with a default of 100. `page` takes the opaque cursor found in the `next_page` field of the previous response. A null `next_page` means that no more results remain.

```
GET /v1/organizations/analytics/apps/chat/projects?limit=1000&page={next_page}
```